To debug a production issue on Railway without leaving a conversation with Claude, a user can ask Claude to fetch build, deploy, or HTTP logs, or to report an environment's live status. Lists of projects, services, and deployments are available in the same way. These lookups come from the Railway connector in the Claude marketplace, whose tools include get-logs, get-status, list-projects, list-services, and list-deployments.